**Clear prompts for Claude Agent SDK structured outputs**

The `prompt` passed to `query()` affects whether a Claude Agent SDK structured output run succeeds. Write it clearly, because an ambiguous prompt makes it harder for the agent to know what output to produce. A JSON Schema supplied through `outputFormat` (TypeScript) or `output_format` (Python) fixes the shape of the data, while the prompt states the task. An example of a specific request is "Find all TODO comments in this codebase and identify who added them".